# How far to trust the `requires_action` idle event: with and without async tools

In Claude Managed Agents (beta), a tool call can wait on the client, either for a custom tool's result or for a confirmation under a permission policy. If such a call is still unanswered when the session has nothing else to do, the session emits `session.status_idle` with a `stop_reason.type` of `requires_action`, and `stop_reason.event_ids` lists the calls that remain open. How much a client can lean on that event depends on whether the session uses async tools, which let the agent continue while a call waits for its answer.

| Question | Without async tools | With async tools |
| --- | --- | --- |
| Does the idle event come? | Yes, even when the client has already sent the result for an allowed custom tool call. The client can ignore it. | It can come much later, or never. |
| When is a call answered? | An allowed custom call can be answered as soon as `agent.custom_tool_use` arrives. | Each call should be answered when its own event arrives. |
| What does the latest idle event give after a reconnect? | `stop_reason.event_ids` lists the calls to answer. | The list can be incomplete. |

With async tools, several idle events can name the same call, so the client runs each call only once. The server does accept a second `user.custom_tool_result` for a call, but that result has no effect, and the tool would have run twice in your system to produce it.

Multiagent sessions add one more source of these calls. When a subagent emits a blocking event, such as a custom tool call or a call needing confirmation, the server cross-posts it to the primary thread.